Reply rates broken down by sequence, rep activity and conversion are three measures of whether outbound sales outreach is succeeding. A user can put questions about all three to Claude after connecting the Unify plugin. Unify's marketplace listing on claude.com presents this as the step that follows finding, enriching and sequencing prospects: "Then ask what's working."